When a customer backs out partway through approving an app for Linked billing (beta, Claude API), their Claude organization stays unconnected, and the app receives `access_denied` on the browser's return. An app shouldn't read every `access_denied` as a refusal, since, for example, a person with no linkable organization leads to the same error. The deliberate exit is the **Cancel** button on the approval page.